A product manager has spent an afternoon in a long conversation with a hosted research agent. He worries that a restart of the container will wipe the history.

In the Modal deployment from Anthropic's claude-cookbooks repository, that history is kept by default. The deploy script `modal_app.py` mounts a `modal.Volume`, Modal's storage volume, at the path `/data`. This is the same approach as the Tier 1 local Docker deployment: the agent image's `CLAUDE_CONFIG_DIR` environment variable defaults to `/data`, and mounting that path gives persistence. Session transcripts therefore survive sandbox restarts.

He needs no extra configuration for this. The cookbook adds one warning: `modal.Volume` has explicit commit semantics, so many sandboxes writing many sessions concurrently can lose writes. The teardown script also removes the volume.